Which Okta address should Anthropic be told to trust? A tool-rental shop's developer, building an assistant that explains equipment to customers with Claude, has two candidates: the bare company domain and a longer address ending in a server ID.

The longer one is correct. In Workload Identity Federation (WIF), which swaps an Okta token for a short-lived Claude API token, the federation issuer's `issuer_url` must include the custom authorization server path `/oauth2/<auth-server-id>`. Okta's built-in default server counts as a custom one, and its path is `/oauth2/default`.

```json
{
  "name": "okta-prod",
  "issuer_url": "https://acme.okta.com/oauth2/aus1a2b3c4d5e6f7g8h9",
  "jwks": { "type": "discovery" }
}
```

The Okta org authorization server, recognizable by its `/oauth2/v1/token` endpoint with no server ID, cannot be used. Okta does not publish signing keys for its tokens, so external parties cannot validate them.